The `cold-start-interview` skill of the litigation-legal plugin (anthropics/claude-for-legal) ends with a different message for each role. An `in-house` user hears that every matter intake will read from the new profile and is invited to run `/litigation-legal:matter-intake` on their most live matter. A `solo` user receives the same invitation, to see the intake with their configuration. A `firm-associate` user is instead asked to check the captured pivot fact (the fact the case turns on) and to name the next deadline as the place to start.